**Q: We want to give a contractor the key for our Safety Cases integration. It can only touch Safety Cases, can't it?**

No, it can do much more. On Claude Platform, the credential for the beta Safety Cases API is a Console Admin API key, and gaining Safety Cases access takes nothing away from it. The holder can still do everything else that such a key allows, such as managing workspaces. Weigh that before sharing it, and limit who holds these keys.

The key is narrow in a different respect: which Safety Cases it sees. It reaches only those of its own organization. That stays true when your organization sits under a parent organization, so the key doesn't reach the Safety Cases of other organizations under the same parent.